`-32002` and `-32042` are error codes from earlier Model Context Protocol (MCP) versions that implementations of version 2026-07-28 MUST NOT emit. `-32002` meant resource not found in 2025-11-25 and earlier and has been replaced by `-32602`. `-32042` meant URL elicitation required and existed in 2025-11-25 only. Codes defined by earlier versions remain reserved and will not be reused. Clients SHOULD still accept `-32002` from servers implementing earlier versions.